`register(on)` is the function that a Claude Code mod's hooks module exports. A mod is a plugin of event handlers called hooks, and Claude Code calls `register` once when the mod loads. This JavaScript module counts tool calls:

```javascript
let calls = 0

export function register(on) {
  on('tool.call', async ($, e, next) => {
    calls += 1
    $.ui.invalidate('ui.render')
    return next(e)
  })
}
```

The `tool.call` hook runs each time Claude is about to use a tool. `$.ui.invalidate('ui.render')` asks Claude Code to draw the interface again, and `return next(e)` lets the tool run as usual. The top-level `calls` variable is shared by the file's hooks.